`client.Messages.Create` is the call that sends a raw-schema structured outputs request in the Claude C# SDK. Structured outputs make Claude's response follow a JSON schema. The call is awaited on a `new AnthropicClient()` and takes a `MessageCreateParams`. Three namespaces are imported.

```csharp
using System.Text.Json;
using Anthropic;
using Anthropic.Models.Messages;

var client = new AnthropicClient();

var response = await client.Messages.Create(new MessageCreateParams
{
    Model = Model.ClaudeOpus5_6,
    MaxTokens = 1024,
    Messages = [new UserMessageParam { Content = "Extract the sender's name and email." }],
    OutputConfig = new OutputConfig
    {
        Format = new JsonOutputFormat { Schema = schema },
    },
});
```

Here `schema` is a `Dictionary<string, JsonElement>`.